**Part A3 of the Binder Gauntlet: controls go through the design screen**

Binder Gauntlet (`binder-gauntlet`) is a skill in the GitHub repository anthropics/life-sciences for designing and checking de novo miniprotein binders. Part A3 of its gauntlet handles the control sequences kept in the `controls/` folder, which are known binders and non-binders. The gauntlet runs them through exactly the same screen that the binder designs go through. Part 3 of the skill's `rubric.md` then reads the design panel against those controls.